An analyst at an investment firm prepares slide decks for partners who dislike rambling text. He assumes that getting correct financial answers from a model means turning it up to maximum and accepting long outputs.

A customer quoted on the Claude Platform page reported otherwise. Effort is the platform setting that chooses how hard Claude works on a task. On the customer's BigFinance Bench, Claude Opus 5.5 at its lowest effort setting beat Opus 5 at high effort with about 60% fewer output tokens. The customer, who noted that financial firms need consistently correct outputs, added that Opus 5.5's answers are shorter and better structured and that its slides come out denser, more in line with industry standards. These are results on that customer's own benchmark.